**`session_actor` in `created_by`**

`session_actor` is the `created_by` type that the Claude API's beta List Memory Versions endpoint reports for a memory version written by an agent during a session, for example through the store's mounted filesystem at `/mnt/memory/`. The object carries a `session_id` beginning with `sesn_`. It names the session itself, not the user or API key that started the session.

```json
"created_by": {
  "session_id": "sesn_011CZkZAtmR3yMPDzynEDxu7",
  "type": "session_actor"
}
```